Gareth, a music theory instructor, finished an introductory course on working well with AI over the summer. He liked the ideas, but in September he stood in front of his class unsure how any of it should change his lessons or assignments.

The introductory course he took was AI Fluency: Framework & Foundations, and his next step is Teaching AI Fluency on Claude Academy. The newer course builds on feedback and questions that arose from that earlier one. It answers a specific question: "how can I apply this framework to my personal teaching practice?" That is the gap Gareth noticed. Having completed AI Fluency: Framework & Foundations, he has already done the preparation that participants should complete for deeper understanding, so he can begin Teaching AI Fluency and apply the 4D Framework to his own teaching.